**What's the recipe for comparing plugin inventories between linked Claude Enterprise organizations without a key per org?**

Use one key with `read:org_audit` or `read:compliance_org_data` that was created for all linked organizations under your parent organization. Then call the Plugins API once per organization, adding the `organization_id` query parameter, which every `GET` endpoint accepts:

```
GET /v1/organizations/plugins?organization_id=<organization UUID>
x-api-key: <your key>
anthropic-version: 2026-10-21
```

Each target organization must itself have access to the Plugins API, otherwise the request returns `404`. The `read:compliance_org_data` scope grants these reads only while the Compliance API is on. This route is for reading: writes do not accept `organization_id`, so fixing any difference you find takes a `write:plugins` key created in the organization you want to change.